**`billing_policy` as a fallback after a refusal**

`billing_policy` can redirect the cost of a refused linked billing request to you. Resend the request with `bill_to: "self"` in it, and your organization pays instead of the customer. The resend must authenticate as your operator service account; a customer's access token is the wrong credential here. Linked billing is a beta feature of Claude Platform OAuth, and requests that include `billing_policy` need the `user-profiles-billing-2026-10-01` beta header. This fallback is closed to any organization that Anthropic has limited to billing customers, since it can't pay for its own requests.